A car dealership's virtual sales assistant begins every Claude API call with the same long block of text: trim levels, financing rules and tone guidelines. Replies feel slow, and the input bill keeps climbing. The developer has started deleting useful details from the instructions to save money.

Prompt caching avoids that trade-off. It reuses previously processed portions of a prompt across API calls, so a large system prompt, document or conversation history is read from cache at a fraction of the standard input price instead of being reprocessed on every request. Cost and latency both go down.

Billing has two parts. A cache write is charged when content is first stored, at 1.25x the base input price for 5 minutes or 2x for 1 hour. A cache read is charged when a later request retrieves it, at 0.025x to 0.1x of base input, depending on the model.